**`sandbox.enableWeakerNetworkIsolation`**

`sandbox.enableWeakerNetworkIsolation` is a Claude Code setting that was added in version 2.1.69 and is available on macOS only. It allows Go programs like `gh`, `gcloud` and `terraform` to verify TLS certificates when a custom MITM (man-in-the-middle) proxy is in use with `httpProxyPort`.